`otlpHeaders` is a managed-configuration key for Claude Desktop on 3P, the third-party deployment of the app. Shown in the app as "OTLP headers" and available since version 1.2581.0, it takes an object of name → value pairs that become static headers for your OpenTelemetry (OTLP) collector. It is meant for routing and tenants only. Credentials do not belong in it. To authenticate to the collector, use `otlpAuthMode` (Collector authentication) or `otlpHeadersHelper` (OTLP headers helper script).